`blockedMarketplaces`, `disableCommandPluginSources` and `channelsEnabled` are Claude Code plugin and channel keys that work only in managed settings, the configuration an organization deploys. `blockedMarketplaces` blocks plugin marketplace sources for the organization. `disableCommandPluginSources` blocks plugins that install by running a command the marketplace declares. `channelsEnabled` allows channels for the organization. None of the three can go in a user, project or local settings file.